Different source documents, a different time window and a different amount of context are needed for each data point that Carta Healthcare's Lighthouse platform extracts from clinical records. Anthropic's article on the company uses this to make a wider point: how well an AI agent performs depends on its inputs as well as on the model, and even the best prompt does poorly when its information is incomplete, unordered or poorly scoped. Deciding which information goes in, which stays out and in what order is the work the article calls context engineering.